The ID of the workspace you created for Enterprise Frontier Safeguards (EFS, in beta) is what your requests must carry for EFS to cover them on Claude Models on Google Cloud (Anthropic managed). Two groups of requests need it. The first is the set of test requests you send while checking the setup. The second is every request afterward that EFS should cover, including production traffic once you move it over. EFS applies to every request to every model in a workspace where it's turned on.